**The `e.requestId` check in a Claude Code mod's pane hook**

For a pane, `e.requestId` holds the `id` that the pane was opened with. A `ui.render` hook filtered on `{ component: 'Pane' }` runs each time Claude Code draws a pane, so a mod (a plugin with hook code) compares `e.requestId` with its own `id`. On a mismatch it returns `next(e)`, which leaves other mods' panes alone. In JavaScript:

```javascript
const PANE = 'hello-tabs'

on('ui.render', { component: 'Pane' }, async ($, e, next) => {
  if (e.requestId !== PANE) return next(e)
  // build and return this pane's content
})
```